**Q: I have a weekly routine for copying leads into our CRM, and it's a pain to describe in writing. Can I just show Claude how I do it?**

You can record it as a skill in the Claude desktop app. Skills are saved instructions that let Claude repeat a workflow the way you do it whenever that work comes up.

1. Start the recording from the plus menu in the message box.
2. Do the task once, saying what you're doing as you go.
3. Choose **Done**, review the skill Claude proposes, and save it.

The skill is then available in Claude. While recording, don't type passwords or secrets, and don't show sensitive information or private conversations.